**Q: We're syncing to-dos from our internal tracker into HubSpot, and I need to map title, description, whether it's done, urgency and so on. What does HubSpot call those?**

To-dos correspond to the HubSpot `tasks` object, reached at `/crm/v3/objects/tasks`. The HubSpot CRM API reference shipped in the `hubspot` plugin of `anthropics/claude-tag-plugins` names six key task properties: `hs_task_subject`, `hs_task_body`, `hs_task_status`, `hs_task_priority`, `hs_task_type` and `hs_timestamp`. Your title goes in `hs_task_subject`, the description in `hs_task_body`, and urgency in `hs_task_priority`. Completion belongs in `hs_task_status`, whose values include `NOT_STARTED` and `COMPLETED`, among others. Every new task also needs `hs_timestamp`, written as ISO-8601 or epoch milliseconds. To see a property's full definition, including its `options[]`, call `GET /crm/v3/properties/tasks/hs_task_status`.